**I'm reducing a Claude Tag Bundle's access. Why would that be validated like an addition?**

*I'm swapping `acme/*` for `acme/api`. Surely narrowing only counts as a removal?*

It counts as adding an entry. In Update Bundle Repositories (Claude Tag API, beta, Claude Enterprise only), an entry is "added" whenever a current read wouldn't return it in that same list. A list holding `acme/*` doesn't return `acme/api`, so `acme/api` is new. A name that appeared only in an earlier read is treated as added too.

Every added entry has to belong to a connected GitHub organization. For github.com, that means Claude's GitHub App is installed there and the organization is connected in claude.ai. When the entry names a single repository, as `acme/api` does, the GitHub App must also reach that repository.